**Worked example: putting a support tool under `auto`**

A team builds a support agent on Claude Managed Agents (beta) with the Python SDK. The agent has one custom tool, meaning a tool that the team's own application executes. They want the server to judge each call, which is the `auto` permission policy: the server allows the call, denies it, or asks for approval.

Two checks come first. The application has to act on each call's outcome, because code that runs every requested call can execute denied calls or calls still awaiting approval. The team also updates to the latest SDK version, since older tool runners and environment workers can run denied calls.

The policy is a `permission_policy` field placed in the custom tool definition itself:

```python
agent = client.beta.agents.create(
    name="Support Agent",
    model="claude-opus-5-6",
    tools=[
        {
            "type": "custom",
            "name": "add_ticket_note",
            "description": "Add an internal note to one support ticket and return the note ID.",
            "input_schema": {
                "type": "object",
                "properties": {
                    "ticket_id": {"type": "string", "description": "The ticket ID"},
                    "note": {"type": "string", "description": "The text of the note"},
                },
                "required": ["ticket_id", "note"],
            },
            "permission_policy": {"type": "auto"},
        },
    ],
)
```

The wording of `description` affects the evaluation. Under `auto` the server relies on the tool's name and description, so this one states what changes: an internal note is added to a single ticket.

Suppose a call comes back with `evaluated_permission` set to `"ask"`. If the team confirms it with `"allow"`, their application runs `add_ticket_note` and sends the result. If they deny it, nothing runs, and the agent's tool result reports the rejection together with their `deny_message`.